**Q: Judging by the name, Appointment Booking for GoHighLevel only touches calendars, so I'd get nothing for invoices or contacts. Correct?**

No, the name is narrower than the plugin's stated scope. The listing for Appointment Booking for GoHighLevel in the Claude marketplace says: "You get all MakeBox tools for GoHighLevel, not only appointments." It puts the total at more than 700 actions and names the areas they cover as contacts, conversations, deals, workflows, invoices, emails, social posts, AI agents and more. Invoices and contacts are both on that list. The figure of more than 700 actions is the listing's own claim about the MakeBox tool set for GoHighLevel.